Cloning and pushing a mounted GitHub repository in a Claude Managed Agents session (beta) use one credential, a GitHub token supplied on the repository resource. You won't see that token again in what the API returns, since it isn't echoed back. The optional field that carries it on the `github_repository` resource is `authorization_token` (`authorizationToken` in Java and PHP, `AuthorizationToken` in C# and Go). A Python resource entry that sets it:

```python
resources = [
    {
        "type": "github_repository",
        "url": "https://github.com/org/backend",
        "authorization_token": "ghp_your_github_token",
    },
]
```